`/law-student:customize`, in the law-student plugin of Anthropic's claude-for-legal repository, gives Claude a fixed order for making a change to a student's study profile. Claude shows the current value, asks for the new value, and explains what changes downstream, meaning how the plugin's other skills will act differently. It then confirms with the user and, after that, writes the change to the config.